**We've stayed on Claude Opus 4.8 because newer models surely cost more. What would change with Claude Opus 5.6?**

The newer model is the cheaper one. Prices below are input / output per million tokens.

| | Claude Opus 4.8 | Claude Opus 5.6 |
| --- | --- | --- |
| Price | $5 / $25 | $4 / $20 |
| Knowledge cutoff | Jan 2026 | Oct 2026 |
| Context window | 1M | 1M |
| Max output | 128K | 128K |
| Thinking | Adaptive | Adaptive (always on) |
| Default effort | `high` | `medium` |

Adaptive thinking lets the model decide how much to think, steered by the effort parameter, and on Claude Opus 5.6 it is always on. If your Claude API requests never set effort, migrating moves them from `high` to `medium`.